**Tracking who may analyze which teams**

In a spreadsheet, Oluwaseun notes which department heads at his manufacturing company may run Claude usage analyses and for which teams. After a reorganization and two departures, he no longer trusts the sheet.

What he is tracking is each member's delegated scope in Smart Reports: the directory groups, or the values of one directory attribute, that the member may run reports on. The Compliance API records `claude_insights_resource_access_updated` when that scope changes. An organization admin can set the scope or revoke it. Smart Reports itself, acting as a system actor, also revokes it when the member leaves the organization, so some of these changes have no admin behind them.

```http
GET /v1/compliance/activities?activity_types[]=claude_insights_resource_access_updated
```